Pinning the tool list is the precaution that multi-turn code takes when it uses the MCP connector, the Claude Messages API beta for calling tools on a remote MCP server. Four models make it necessary: Claude Opus 5.6, Claude Sonnet 5.6, Claude Fable 5.2 and Claude Mythos 5.2. Each of them counts a change to a server's tools as an edit to the conversation history, so the request that follows the change can return a 400.